**A status panel that depends on display text**

Henrik's editor plugin has a panel that shows how much of the conversation's context each category uses, along with the account's plan. To find a row, he compared its visible label with a hard-coded string. Some subscribers also complained that the panel described them as API customers.

Version 0.3.352 of the Claude Agent SDK for TypeScript changed both points. It added an `id` to each category in the structured usage of the `/context` command, so a host app can find a row without matching its display name. Henrik now looks rows up by `id`.

The same version changed `subscriptionType` in the account info. For a subscription login whose plan is unknown, the value became "Claude subscription" instead of "Claude API". Henrik adds the new string to the code that branches on that field.